**Reference: the tools of the Felt Maps plugin, compared by subject**

The Felt Maps plugin on the Claude marketplace connects Claude to Felt, a platform for interactive maps. Its listing shows 24 tool names in one list. Sorted by what each name refers to, they fall into four groups, with `who_am_i` standing apart.

| Subject | Count | Tools |
|---|---|---|
| Maps | 6 | `create_map`, `get_map`, `update_map`, `delete_map`, `list_maps`, `share_map` |
| Layers | 7 | `get_map_layers`, `get_layer_properties`, `update_layer_properties`, `delete_layer`, `duplicate_layer_to_map`, `inspect_layer_columns`, `poll_layer_processing_status` |
| Uploads and imports | 4 | `upload_contents_to_map`, `prepare_file_upload`, `import_layer_from_url`, `refresh_url_layer` |
| Data sources | 6 | `browse_data_sources`, `browse_data_source_tables`, `inspect_data_source_table_columns`, `get_tabular_data_from_data_source`, `add_data_source_table_to_map`, `create_layer_from_data_source` |

The map group operates on whole maps, and its names cover creating, reading, updating, deleting, listing and sharing them. The layer group is the largest, with seven tools aimed at the layers that sit on a map.

Two pairs of names are easy to confuse. Both `inspect_layer_columns` and `inspect_data_source_table_columns` refer to columns, but the first names a layer and the second names a table in a data source. Likewise, `delete_map` and `delete_layer` differ in their target.

The upload group splits evenly. Two of its tools mention uploads (`upload_contents_to_map` and `prepare_file_upload`), and two mention a URL (`import_layer_from_url` and `refresh_url_layer`).